**A colleague's notes say to include `betaFeaturesEnabled` in our Claude Desktop managed configuration so that people can use beta features. Is that still good advice?**

Those notes point to a deprecated key. `betaFeaturesEnabled`, described as "Allow beta features", was added in Claude Desktop v1.14271.0 (2026-06-18) and deprecated in that very same release, so no version shipped it as a current, non-deprecated key.

It is easy to confuse with the other keys from v1.14271.0. That release also added the boolean `chatAdvancedFileAnalysisEnabled` for advanced file analysis and the integer `inferenceSessionLifetimeSec` for the sign-in session lifetime. Of the three, `betaFeaturesEnabled` was the only one that the release marked as deprecated.